**I'd honestly rather not manage any certificates. When is the plain setup token fine for a Claude Enterprise MCP tunnel?**

Go with the setup token when none of these four situations describes you:

- You can't give the deployment a setup token or access to `api.anthropic.com`.
- The certificate authority (CA) key has to stay out of the deployment.
- You deploy with `kubectl apply` or Kustomize.
- You want several clusters to share one CA.

Any one of them points to your own certificates, and the second and third require your own server certificate. With a setup token, the tunnel stack's setup component creates and adds the CA and handles the server certificate. One chore remains: you still replace the CA in time before it expires.